**The step before writing or compiling LaTeX in the LaTeX to PDF plugin**

A request for a thesis, a report or Beamer slides as a PDF is a listed occasion for one component of a Claude marketplace plugin, and so is a request for a resume, CV, cover letter or paper. Having an Overleaf project or a .tex file that needs compiling counts as well. These cases are examples of a general rule on timing: the component is meant for use before any LaTeX is written or compiled. That component is `latex-to-pdf`, which is included in the LaTeX to PDF plugin.